**Timeline: two threads approach one cap in a Claude Managed Agents session**

A multiagent session, in which an agent delegates work to other agents on separate threads, is migrating a repository under a $40.00 budget. Thread A edits code and thread B runs checks on a different model.

**Early on.** Both threads draw on the same $40.00. Per-thread caps do not exist. Each thread's consumption is priced at the list price of the model serving it, and the amounts add up to one list cost.

**Near the cap.** Thread B calls a tool that needs the client's approval and waits at `requires_action`. Thread A starts a model request while the total is still under $40.00, so the platform's pre-request check lets it through.

**Crossing.** That request takes the total past $40.00 and completes anyway. Overshoot of this kind is limited to one model request per running thread, though with async tools any scripts and calls still open can continue and add more.

**Thread A pauses.** Before A's next model request the check finds the cap reached, and A stops at `budget_reached`. Threads pause independently, so B is still waiting on its tool.

**What the client sees.** The session reports `requires_action`, because a pending tool ask outranks the cap. The client answers with `user.tool_confirmation` as usual. That event is a settle event, one that resolves work already in progress, and it is accepted at the cap along with `user.tool_result`, `user.custom_tool_result` and `user.interrupt`.

**A failed nudge.** The client then sends a `user.message` asking the agent to continue and gets a 400 that lists those four events. No event restarts a session at its cap.

**Recovery.** A session paused this way is `idle` with `stop_reason: budget_reached`, with history and sandbox preserved. The operator raises the cap, and the paused work picks up automatically.